A ski resort's conditions chat runs on the Claude API under a firm rule that each conversation may not cost more than it does now. The developer assumes this rules out every speed option with a price attached, such as fast mode, pre-warming or a longer cache duration.

In `/claude-api latency-optimize`, the "No extra cost" limit applies to total cost per task, not to each change. A paid lever, meaning a latency option that adds cost, may be tried when it is paired with savings that could bring the total back to today's cost or lower. A smaller model and fewer output tokens are two such savings. The resort could therefore test a paid lever together with shorter snow reports.

Two bounds apply. Only the most promising pairings are tried, and all of the testing stays inside the testing budget that the developer approved.